People who want fixes and new features in Claude's Mac or Windows app as early as possible can take a new version roughly once a day and accept that it may be less reliable; that option is called Latest. People who put reliability first can stay with less frequent, more heavily tested versions, at the cost of sometimes waiting a few extra days; that option is Stable, and it is the default. The setting that chooses between the two is the Claude Desktop release channel.